The opening user message of a Claude Code conversation can come from a hook. This works in `-p` non-interactive runs, Agent SDK sessions, VS Code extension sessions, and cloud sessions. If both a hook-supplied message and your own prompt are present, the hook's string goes first and your prompt becomes the following turn. A SessionStart hook, which fires as a session starts or resumes, provides that string through the `initialUserMessage` field of `hookSpecificOutput`. Claude Code ignores the field from a plugin that finishes installing after the SessionStart hooks have run.